Ten million tokens a month, written as 10M on Claude Marketplace, is where capacity starts for the agentic AI engine of the Tenable One Exposure Management Platform. Capacity comes in packs, and each pack holds 1M tokens. Those two figures, the 10M monthly starting point and the 1M-token pack size, are the capacity terms for Tenable Hexa AI.